A developer running a customer support chat on the Claude API worries that its large, cached system prompt must be rewritten at full price every few minutes, however often customers use it. She has been budgeting for a fresh write on a fixed clock.

Claude's prompt caching behaves more generously than that. A cache entry has a time to live (TTL), and each request that reads the entry resets its expiry timer with no extra charge for the refresh. The rule covers both lifetimes, the default 5 minutes and the optional 1 hour:

```json
"cache_control": {"type": "ephemeral"}              // 5-minute TTL (default)
"cache_control": {"type": "ephemeral", "ttl": "1h"} // 1-hour TTL
```

As long as another customer's request reads the same prefix before the timer runs out, the entry survives. She pays for the read itself and nothing additional for the extended life.